**Troubleshooting: two compile errors in beta Messages code (Anthropic C# SDK 13.1.0)**

*Symptom 1: error CS0104 on `MessageCreateParams`.*

The file has `using` directives for both `Anthropic.Models.Messages` and `Anthropic.Models.Beta.Messages`. Both define `MessageCreateParams`, and the beta version carries no `Beta` prefix, so the compiler cannot tell which one is meant. If the file only calls `client.Beta.Messages.*`, delete the non-beta directive, which is the safest fix. If the file really uses both sets of types, put the non-beta namespace behind an alias:

```csharp
using Anthropic.Models.Beta.Messages;
using NonBeta = Anthropic.Models.Messages;
```

After the change, an unqualified `MessageCreateParams` resolves to the beta type, and `NonBeta.MessageCreateParams` reaches the other one.

*Symptom 2: Claude's reply cannot be added to the conversation history.*

In a multi-turn loop, the blocks of a `BetaMessage` response have to go back in the next request as an assistant message. Direct assignment fails because response blocks are `BetaContentBlock`, request blocks are `BetaContentBlockParam`, and the first is not assignable to the second. Looking for a `.ToParam()` conversion method does not help, since the C# SDK has none.

The working conversion passes each block's JSON to the `BetaContentBlockParam` constructor. Here `resp` is the `BetaMessage` just received and `messages` is the history list:

```csharp
using System.Linq;

messages.Add(new BetaAssistantMessageParam
{
    Content = resp.Content.Select(b => new BetaContentBlockParam(b.Json)).ToList()
});
```

Wrapping the JSON returns thinking blocks and compaction blocks (produced by the beta compaction feature) intact. The `System.Linq` import supplies `Select` and `ToList`.